A retail chain's developer automates the same four-click stock lookup all day, on a screen that never changes, while a clerk waits for each answer. Speed matters more to her than anything else. Anthropic's May 13, 2026 article on computer and browser use with Claude covered this case: simple, well-defined workflows where low latency is the highest priority. For teams considering Claude Opus 4.7, it suggested trying Claude Sonnet 4.6 instead. For Claude 4.6 models, it recommended disabling thinking, the reasoning step before an action, which adds latency. The advice carries conditions. Anthropic described these choices as adequate for short, predictable tasks where the UI is consistent and the workflow is known, which describes her lookup.